**`sessions.update()` and conversation titles**

`sessions.update()` is the Managed Agents call that the Chat SDK × Claude Managed Agents quickstart (anthropics/claude-quickstarts) uses to give a conversation its title. The title is simply the first message of a fresh conversation. That text travels from the browser as `useChat` message metadata, and the bridge, the server code joining Vercel's Chat SDK to Managed Agents, writes it onto the session. As a result, the app's sidebar and the Console agree on what the chat is about.